Rashid oversees a migration run and notices that the agents checking the rewritten tests were launched on whatever model the session happened to be using. He asks whether that is acceptable.

Under the Claude Code Migration Kit's 00b judge-setup prompt, it is a deviation. The prompt uses two adversarial reviewers to check that no rewritten test weakened an assertion, and it says to run them on the model filled into the `[reviewer model]` placeholder. That value comes from the Model plan signed off at the feasibility gate, before the judge, the harness comparing original and ported code, is built.

The prompt's wording is direct: "inheriting the session default is a deviation; log it." In Rashid's case, the reviewers should have run on the model named in the Model plan, and since they inherited the default instead, that deviation has to be logged.